An interior-plant shop generates care guides from dozens of horticulture articles. Having added an inexpensive helper, the developer is tempted to let it write the finished guide as well and leave the expensive lead agent only to forward tasks.

When a Claude Managed Agents (beta) roster pairs a large coordinator model with a small worker model, the division runs differently. The coordinator, for example on `claude-opus-5-6`, spends its tokens on planning, checking and synthesis. The worker, for example on `claude-haiku-5-5`, does the bulk reading, which takes many input tokens and little hard reasoning. The coordinator's `system` prompt states the split, as in this argument to `client.beta.agents.create` in the Python SDK, where "Article reader" is the worker's name:

```python
system="Plan the guide. Delegate each reading-heavy question to Article reader, one self-contained task per spawn. When there are more questions than a few spawns can cover, start a workflow run. Keep verification and the final synthesis for yourself.",
```